Anyone quoting AI fluency rates as if they described all AI users would overstate what Anthropic measured. The numbers came from one week in January 2026, from multi-turn chats on Claude.ai only, and from people who probably lean towards early adopters and may not represent the broader population. They say nothing about other AI platforms, seasonal variation or change over time. Anthropic therefore presented the February 2026 AI Fluency Index as a baseline for that group rather than a universal benchmark.